**Telemetry endpoint**

**Telemetry endpoint** is a setting on the Config page in Claude for Government. An administrator fills it in to export Claude Desktop telemetry to the agency's own OpenTelemetry collector. The export has a single destination: data goes to the endpoint that was configured and nowhere else. Prompt, response, and tool content is added only through a separate setting, **Telemetry content capture**, which has nothing selected by default.